**A CI job that gets a 403 on a continued conversation**

A leftover key or token from a different organization can take priority over the credential you intend to use, so unset it before anything else. This is the first step when Claude Code or the Claude Agent SDK returns a 403 for a conversation from another organization. On a laptop, you then sign in to the original organization. With neither sign-in nor federation settings, one of its Developer API keys works. A CI job or server uses that organization's Workload Identity Federation settings.